Your Anthropic account team is the contact for requesting access to self-hosted Claude Managed Agents, the version of Managed Agents in which you run the server, its database and the sandboxes. If you belong to a Claude Console organization that already has access, you sign in to the Claude Console at platform.claude.com and switch to that organization.